`anthropic.MessageBatchResultsParams{}` is the third argument to `ResultsStreaming` in the Go SDK for Claude's Message Batches API, and `anthropic.MessageBatchGetParams{}` plays the same role for `Get`. Methods on `client.Messages.Batches` that take a batch ID expect a params struct right after it. The struct is required even when there is nothing to put in it.

```go
stream := client.Messages.Batches.ResultsStreaming(ctx, batch.ID, anthropic.MessageBatchResultsParams{})
defer stream.Close()
```